`/brief incident [topic]` runs the incident brief mode of the `/brief` skill, which is part of the legal plugin in Anthropic's GitHub repository anthropics/knowledge-work-plugins. This mode gives a rapid briefing for developing situations that require immediate legal attention. The skill's examples of such situations include data breaches, litigation threats, regulatory inquiries and IP (intellectual property) disputes, and the list is left open.